`agent_toolset_20260401` is the built-in toolset for Claude Managed Agents, configured in the `tools` array of the TypeScript beta call `client.beta.agents.create`. Its `default_config` sets the baseline, here enabling tools under the `auto` permission policy, where a call can pause for your approval. Its `configs` array adjusts tools by name, and the example uses it to switch off `web_fetch` and `web_search`.

```typescript
{
  type: "agent_toolset_20260401",
  default_config: { enabled: true, permission_policy: { type: "auto" } },
  configs: [
    { name: "web_fetch", enabled: false },
    { name: "web_search", enabled: false },
  ],
}
```